Adding COOP/COEP headers is the fix that the Zoom plugin for Claude gives for a problem specific to running the Zoom Video SDK on the web. According to the plugin's Video SDK troubleshooting reference, missing headers may be to blame when a web app reports this failure. It appears in the "Web-Specific Issues" table as the SharedArrayBuffer error.